**Q: I administer Claude Code for our team and I'm filling in the marketplace allowlist. How exactly does an entry have to match? Can I allow a whole GitHub org?**

The allowlist is `strictKnownMarketplaces`, and matching depends on each entry's marketplace source type:

- `github` allows the same `repo`, `ref`, and `path`.
- `git` allows the same URL, `ref`, and `path`.
- `url` allows the same URL.
- `file` and `directory` allow the same path.

For a whole owner, set `repo` to `owner/*` in a `github` entry. That wildcard doesn't carry over to adding marketplaces: `claude plugin marketplace add` rejects `owner/*`, and `extraKnownMarketplaces` takes it literally, so the clone fails. Note that `ref` and `path` count toward a `github` or `git` match.